A cleanup job deletes a Claude Enterprise group called "Interns 2023" for a radio network's northern station, and the southern station soon asks where its intern group went. The developer had assumed a key created in one station's organization could affect only that station.

For most scopes on an Enterprise Admin API key, that assumption holds. Group scopes differ. `read:rbac_groups` reads groups and their members, while `write:rbac_groups` creates, renames, and deletes groups and adds and removes group members. Groups belong to the parent organization, the level that holds several linked organizations, and those linked organizations share them. A key with these scopes can therefore reach beyond the organization it was created in.

Both stations were using the same group. The developer changes the job to list groups and their members with `read:rbac_groups` and show them for review before any delete.